A customer support supervisor wants Claude to draft replies in her team's style, and she is about to paste in an old ticket response as a sample. It has the right warmth, but it also apologizes three times and rambles at the end. Anthropic's article "Best practices for prompt engineering for 2026," published November 10, 2025, gave a reason to clean it up first.

The article noted that Claude 4.x and similar advanced models pay very close attention to details in examples, meaning the sample outputs placed in a prompt to show what is wanted. It therefore advised making sure that examples align with the behaviors to be encouraged and minimize any patterns to be avoided. Following that advice, the supervisor keeps the warm opening, cuts the repeated apologies and the rambling close, and uses the edited reply as her example.